Comparing two long JSON request bodies by eye, the developer of a real-estate listing assistant on Claude Opus 5.5 sees dozens of differences and cannot tell which one caused a 400 error on the next turn. Only some parts matter. On models with preserved thinking, the Claude API ties each `thinking` block's `signature` to the top-level `system` prompt, the set of `tools`, and every message before the block.

`prefix_diff.py`, a dependency-free Python 3 script in the preserved-thinking migration workflow, fits this job. It diffs consecutive request bodies in exactly the parts that the check compares, and it names each difference in the API's own vocabulary. It needs no credentials.

To look for the responsible code, the developer can run the script with `--scan`, which greps a repository for the usual culprits behind such edits.